# How to make a Claude agent finish sooner

An agent on Claude Platform can be sped up through its prompts, through its effort setting, or by paying for faster output. Work through these steps to pick one.

**1. Add two time signals together.** State that time matters, either in the first `user` message or in the system prompt. Then include the elapsed time on every request, so the agent always sees the clock. The goal is an agent that finishes earlier and spends less.

**2. Set expectations by task type.** Anthropic measured a single Claude Opus 5.5 agent at `medium` effort, and the savings varied widely:

| Benchmark | Time on the typical task | Other effects |
| --- | --- | --- |
| DRACO (research) | 47% less | Cost 60% lower, average score 4.1 points lower |
| HLE | 14% less | |
| Internal physics set | 7% less | Score 3.0 points lower |

**3. Score your own tasks before adopting the change.** The signals can cost quality, as the DRACO and physics results show.

**4. Compare with lower effort.** Effort is a request-level lever that trades cost for intelligence. Dropping it to `low` saved more time and more money than the two time signals in the same measurements, but it gave up more score as well.

**5. Consider buying speed.** Fast mode is available on Claude Fable 5.2 and Claude Opus 5.5 with this setting:

```
speed: "fast"
```

It delivers up to 2.5x higher output tokens per second, and tokens cost twice the standard prices. Choose the speed before a conversation begins, because a change partway through misses the prompt cache.